A property management tool splits leases and building manuals into pieces before indexing them for a Claude-powered tenant assistant. The splitter has one hard-coded cap of 30,000 tokens, and the developer is about to switch the leases to a model tuned for legal text.

The cap has to respect each model's context length. Anthropic offers no embedding model, so the index comes from Voyage AI by MongoDB, where embeddings represent text as numbers for similarity matching. Voyage AI's text embedding models (such as `voyage-4`), multimodal models (`voyage-multimodal-3.5`, `voyage-multimodal-3`), and rerankers (such as `rerank-3`) have a 32,000-token context length.

The one exception among them is `voyage-law-2`, the previous-generation model optimized for legal retrieval, which is limited to 16,000 tokens. The manuals can keep the 30,000-token cap with `voyage-4`, but lease pieces sent to `voyage-law-2` need a cap of 16,000 tokens or lower.